By default, a member whose spend limit increase request is approved through the Claude API receives an email from Anthropic. A caller who does not want that message sent can turn it off for the approval with one optional boolean body parameter, `suppress_notification`, on the beta endpoint Approve Spend Limit Increase Request. Leaving the parameter out means the email goes to the requester.

```bash
curl https://api.anthropic.com/v1/organizations/spend_limit_increase_requests/$SPEND_LIMIT_INCREASE_REQUEST_ID/approve \
    -H 'Content-Type: application/json' \
    -H 'anthropic-version: 2026-10-21' \
    -H "Authorization: Bearer $ANTHROPIC_API_KEY" \
    -d '{"amount": "50000", "period": "monthly", "suppress_notification": true}'
```